Arjun's parser crashed on the reply his backend got after closing out an old workspace. He had written it to expect a plain string under `human_review`, and it received an object.

That matches how the Claude API's Archive Workspace endpoint, in the beta organization API, shapes its example response. A POST to `/v1/organizations/workspaces/{workspace_id}/archive` returns a `BetaWorkspace` object whose `inference_data_privacy` field holds three entries, each an object with a `type` key. In the example, `human_review` has type `"disabled"`, `safeguards_storage` has type `"internal"`, and `transcripts_storage` has type `"internal"`.

```json
"inference_data_privacy": {
  "human_review": { "type": "disabled" },
  "safeguards_storage": { "type": "internal" },
  "transcripts_storage": { "type": "internal" }
}
```

The fix is to read one level deeper, for instance `inference_data_privacy.human_review.type`, and to do the same for the two storage entries.